**NetSuite and Infor M3 quantity signs**

NetSuite and Infor M3, the two ERP systems named in the join-keys reference of Claude for Manufacturing's data-consolidate skill, record line quantities with opposite signs. According to that reference, NetSuite writes sales order and item fulfilment line quantities as negative numbers, representing stock leaving. Infor M3 writes the same quantities as positive numbers. As a result, rows from Infor M3 never raise the `sign_convention` integrity flag, which tests for record types whose lines are all negative.